**Checking that machine-wide skills reached the Code tab**

After deploying skills for all users of a machine, an administrator can verify the result from the prompt box in Claude Desktop's Code tab. Open a fresh session, send one message first, and then enter `/` followed by the opening letters of a skill's name. Seeing the skill among the suggestions shows that it loaded. Use a minimal test skill for this, with nothing in its frontmatter except `name` and `description`. This is the check for enterprise skills.